**Q: Claude's argument map put a paper inside one camp, but I think it straddles two. Do I have to start over with a new prompt?**

There's no need to restart. Tell Claude in the same conversation where you would draw the boundary differently, and it redraws the literature map with your correction. You can ask it to treat the paper as a bridge between two camps and to show the effect on the tension lines, the connections that mark where camps disagree. For example:

```
I think the Williamson paper belongs between the analytics and critical camps, not inside analytics. Redraw with it as a bridge and show me what changes about the tension lines.
```